**Our service got its SPIFFE ID months ago for something unrelated. Do I create a fresh SPIRE entry just for Anthropic?**

No, the existing registration is enough. Each workload that calls the Claude API through Workload Identity Federation must have a SPIRE registration entry, which is the record that maps its runtime selectors to a SPIFFE ID. Yours has one, so write down that ID. Only a workload with no entry yet has to be registered first.

The ID matters because you use it as the `subject_prefix` of the Anthropic federation rule. For a workload running as service account `worker` in namespace `inference`, it might look like this:

```text
spiffe://prod.example.com/ns/inference/sa/worker
```

That same ID is the `sub` claim of the JWT-SVID, the signed token SPIRE issues to the workload.